**Q: Someone handed me an MCP server and I have no idea if it's been updated for the 2026-07-28 revision. Can the MCP Inspector figure that out for me?**

Set that server's protocol era to `auto`. With `auto`, the MCP Inspector begins the connection by probing `server/discover`. If the outcome is anything other than modern (modern meaning MCP as of the 2026-07-28 revision), it falls back to the legacy `initialize` request.

You have to opt in, since the default era is `legacy`, which never probes. Two costs come with the probe: it stalls against silent legacy stdio servers, and it adds traffic to the recorded transcript. Choose `auto` in the web client's **Server Settings**, in the `protocolEra` config field, or for one CLI or TUI run with `--protocol-era auto`.